**Can I blank out an agent's name or unset its model in a Bedrock update?**

Neither can be cleared. In the Update Agent endpoint of Claude Managed Agents on Amazon Bedrock (beta), `name` and `model` can each be changed or left alone, but not removed. Omit either one from the request body and the agent keeps its current value.

The `name` field is the agent's human-readable name. It must be non-empty, with a length from 1 to 256 characters.

The `model` field is a full replacement: whatever you send takes the place of the existing model setting. On Bedrock it has to be an inference profile ID such as `us.anthropic.claude-sonnet-5-5`.

```json
{"name": "My First Agent", "model": "us.anthropic.claude-sonnet-5-5"}
```